`/revise-claude-md` is the command in the CLAUDE.md Management Plugin, one of Anthropic's plugins in the `claude-plugins-official` repository. It captures learnings from the current session into CLAUDE.md. The time to run it is the end of a session, specifically when that session revealed missing context. It is invoked like this:

```
/revise-claude-md
```